Two engineers at a parcel-locker company improve a Claude Opus 4.5 job that already ends its request with a prefill, which is opening text written into a final `assistant` message. One adds a schema for the output and gets an immediate failure. The other switches on step-by-step reasoning, sees success, and later notices that no reasoning ever arrives.

Both results follow from prefill limits on Claude 4.5 and earlier models. Pairing a prefill with structured outputs, set through `output_config.format`, makes the Messages API return a 400 error whose `message` explains the cause. Pairing it with extended thinking, where `thinking.type` is `enabled`, is the quiet case: no error appears, the API handles the request as though thinking were off, and the response lacks a `thinking` block.

To use either feature, the engineers remove the prefill and end `messages` with a `user` message.